# Glossary: interrupts and workflow runs in Claude Managed Agents

These terms apply to Claude Managed Agents (beta, header `managed-agents-2026-04-01`) when an agent uses dynamic workflows.

**Workflow run.** One execution of a workflow the agent wrote. The work is split into phases and carried out by agents in their own threads.

**Primary thread.** The thread of the session's main agent. The threads that do a run's work are separate from it.

**`user.interrupt`.** A client event that stops the agent's turn, provided it has no `session_thread_id` or names the primary thread. Pointed at one of a run's threads, it stops nothing. In neither case does a run end.

**Paused run.** One of two states an open run might be in after an interrupt, the other being still running. The session's events might not reveal which applies. A paused run might wait for a `user.message` asking the agent to continue its runs.

**`timeout_error`.** A way a paused run can end, because its lifetime might keep passing during the pause.

**Stop request.** A `user.message` asking the agent to stop its runs. No client event ends a run directly, so stopping goes through the agent.

**`result.type: "stopped"`.** The result of a run that the agent stopped on request.

**`workflow_run.status_ended`.** The event reporting that a run is over. It is still sent when the run ends after an interrupt.

**Ending notice.** What the agent receives when a run ends. After an interrupt, the agent's turn on it might not come. The client then reads `result` itself or sends a `user.message`.